**Q: Each of our entity controllers does the intercompany recon a bit differently, and consolidating their work is painful. I've tuned things nicely in Claude Cowork. Can the others use my setup?**

They can if you share your customized skill. Once you've edited `/journal-entry`, the Finance plugin skill in Claude Cowork that prepares journal entries, it carries your match logic, your FX policy, and your journal entry template. Share it with your teammates, and every entity controller runs the same recon. The differences get sorted into the same buckets, such as timing, rounding, and true breaks, and the entries use the same memo format across entities.